**We skip validating tool arguments because our function schemas are marked strict. Is that still safe now that our OpenAI SDK client targets Claude?**

It isn't. The OpenAI SDK compatibility layer for the Claude API ignores the `strict` parameter for function calling. Since the parameter is ignored rather than rejected, the request can look fine while the guarantee you were counting on is gone: the JSON in a tool call is not guaranteed to follow the schema you supplied.

Your handler should therefore treat those arguments as unverified while you test through the layer. When you need the schema enforced, make the call through the native Claude API with structured outputs, which is the route for schema enforcement.